# Questions and Answers: Security, Access and Deployment of Claude in Snowflake

These answers follow Anthropic's customer case study on Snowflake, which integrated Claude into its Cortex Analyst product.

**Where does Claude run?**
Claude runs inside Snowflake's security perimeter. Because of this, Snowflake customers can build and deploy AI applications while their data stays governed.

**Did security affect Snowflake's choice of model?**
Yes. The case study says that security played a crucial role in the decision. It describes an alignment between Snowflake's priority on security and privacy and Anthropic's dedication to building secure and reliable AI.

**Which interfaces do customers use?**
There are three: SQL, Python and REST API. The case study calls these interfaces familiar and credits them with helping easy adoption.

**Can a customer deploy globally?**
Cortex Analyst offers cross-region inference, where inference means running a model to get a response. The case study says this capability enables global deployment and access.

**How long does deployment take?**
According to the case study, Cortex Analyst enables sophisticated AI applications to be deployed in days instead of months.

**Has a customer commented on data safety?**
Jake Hannan, Head of Data at Sigma, has. He said: "Being able to access world-class AI models, all within our trusted Snowflake environment, has been instrumental in giving our team the freedom to explore AI use cases without worrying about the safety of our data."